**`autoPort` left unset in `.claude/launch.json`**

`autoPort` is not set by default in the preview configuration of the Claude Desktop Code tab. When the preferred port is in use, the server then gets the next free port, as with `true`. It stays stopped only when all three of these hold:

- It starts through an `npm`, `yarn`, `pnpm`, or `bun` script.
- The preferred port is hardcoded in that script, or Claude can't inspect the script.
- The port isn't passed in `runtimeArgs`, the arguments given to the start command.

Before Claude Desktop v2.37337.0, Claude asked whether the server needed that exact port instead.